The provenance header is a part of every read made through Lyrenth, a Claude marketplace plugin that converts public URLs into cleaned-up Markdown documents called AIDocuments. The header shows two things: the token count, and how much smaller the result is than the raw page. Each read carries one.